The **Failed** label on the risk detection page of a self-hosted Claude Managed Agents server can have causes on the server itself. One is a shutdown: a check fails if the server shuts down while that check is running. Another is the server's setup. Read the label's tooltip, and if it says that the server's setup stopped the check, look in the server log for the reason.